**From $0.7379 to $0.3653 for the same ten Claude requests**

A 50% saving with no change to the input tokens: that was the result reported in the Claude Cookbook's August 9, 2026 cost optimization guide for ten insurance claim-triage requests. Sent one at a time as synchronous Claude API calls, they totaled $0.7379. Submitted together for asynchronous processing, with matching input token counts for every claim, they totaled $0.3653. The cheaper route was the Batch API, which changes how responses are delivered instead of shrinking the prompts.